**Q: My Claude Agent SDK code review does style, then security, then test coverage, one after another. It's slow. Can this be faster?**

Yes, because those checks are independent of each other. Split them into subagents, which are separate agent instances that the main agent spawns for focused subtasks. The Claude Agent SDK can run multiple subagents concurrently.

For your review, that could be a `style-checker`, a `security-scanner` and a `test-coverage` subagent running simultaneously instead of sequentially. The timing changes accordingly: run in sequence, the review takes the sum of all three durations, while run in parallel it finishes in the time of the slowest one. The gain applies to independent subtasks, so look for pieces of work that don't need each other's results.